Reading all of a Claude Tag Bundle's allowed and blocked hosts can take several requests when the entries fill more than one page. The first request needs no cursor. Each later one sends the opaque cursor string returned by the response before it, and the loop ends when the returned cursor is null. In the Claude API's beta List Bundle Domains endpoint, the cursor arrives in `next_page` and is sent back in the `page` query parameter.